Which identity does a request carry when `ant`, the Anthropic CLI, calls Claude Platform on AWS? There are two possibilities. If you created an API key in the AWS Console, you can hand it over through `ANTHROPIC_AWS_API_KEY` or by piping it to `--aws-api-key-stdin`. Otherwise the CLI relies on credentials such as a role, an SSO session, keys in the environment or the profile in `AWS_PROFILE`: it takes what the AWS default credential chain finds and signs with SigV4. Version 1.42.0 is the minimum, and `ant apply` requires a later one.